A provider's operations analyst has a folder of mixed files: a contract saved as a PDF, a spreadsheet, a slide deck and an old rich-text memo. She wants the words out of all of them as plain text.

The doc-extract skill in Anthropic's Claude for Healthcare plugin (GitHub repository anthropics/healthcare) covers that folder. It extracts plain text from PDF, DOCX, XLSX, PPTX and RTF files, and also from plain text, markdown and HTML. It is meant for cases where a binary document has to become text, such as a contract PDF or a DocumentReference attachment from an electronic health record (EHR). After the one-time `bun install` in the skill directory, she runs it per file:

```bash
bun <this skill dir>/scripts/extract.ts <input-file> [--content-type <mime>]
```

The plugin is experimental, provided for evaluation against test or sandbox systems, and not validated for clinical use.